**`McpServerApplication` in the Spring AI Java MCP server**

`McpServerApplication` is the entry point of the Spring AI Java weather server for the Model Context Protocol (MCP). It is a Spring Boot application class, marked with `@SpringBootApplication`, and its `main` method starts the application. It also declares a bean that converts the `@Tool` methods of `WeatherService` into callbacks for the MCP server:

```java
@SpringBootApplication
public class McpServerApplication {

    public static void main(String[] args) {
        SpringApplication.run(McpServerApplication.class, args);
    }

    @Bean
    public ToolCallbackProvider weatherTools(WeatherService weatherService) {
        return MethodToolCallbackProvider.builder().toolObjects(weatherService).build();
    }
}
```